**Troubleshooting guide: callbacks, video subscriptions and audio in the Zoom Video SDK for Windows**

The Zoom plugin in Anthropic's knowledge-work-plugins repository is partner-built, and its `video-sdk/windows` skill flags several points where a C++ application on the Zoom Video SDK for Windows needs care.

**If callbacks never fire, check for a message pump.** A message pump is a loop that processes Windows messages. According to the skill, the SDK delivers callbacks such as `onSessionJoin()` through Windows messages, so without the loop `joinSession()` appears to succeed and no callback follows. The skill marks this loop as critical:

```cpp
while (running) {
    MSG msg;
    while (PeekMessage(&msg, NULL, 0, 0, PM_REMOVE)) {
        TranslateMessage(&msg);
        DispatchMessage(&msg);
    }
    // Your application logic here
    Sleep(10);
}
```

**If a video subscription fails, check where it is made.** The skill's advice is to subscribe in the `onUserVideoStatusChanged` callback, and it refers readers to its Video Rendering guide.

**When writing the join code, leave audio unconnected.** The `ZoomVideoSDKSessionContext` passed to `joinSession` takes `sessionName`, `userName` and a JWT `token`. The skill calls it important to set `connect` to false and to connect audio once the join has happened. Its example also turns local video off and mutes audio:

```cpp
session_context.videoOption.localVideoOn = false;
session_context.audioOption.connect = false;  // Connect audio after join
session_context.audioOption.mute = true;
```

**If the SDK is unfamiliar, read the guides in sequence.** The order that the skill recommends is SDK Architecture Pattern (a universal 3-step pattern for any feature), Session Join Pattern, Windows Message Loop (the critical fix for callbacks not firing) and Video Rendering (display with the Canvas API).